**Why does MCP have two kinds of groups? One type seems simpler.**

People asked for gathering spaces for two different reasons. SEP-1302, the Model Context Protocol governance proposal created on 2025-08-05 (Final, preserved as a historical record), points to the requests made to CWG, the Discord that hosted informal Community Working Groups. Some groups, such as `search-tools`, formed to collaborate on a deliverable. Others, such as `enterprise`, formed because members had common interests and wanted a sub-community, without specific deliverables yet.

SEP-1302 separates these motivations. Collaboration on deliverables belongs to Working Groups, and shared-interest discussion belongs to Interest Groups.